Being on an Enterprise plan isn't enough by itself to run Claude Code from a browser or phone against a GitHub repository. The user's seat also has to include Claude Code. Subscribers on Pro, Max, Ultra, and Team have the feature as part of their plan. The feature these rules govern is the Claude Code cloud session, in which Claude clones a repository onto cloud infrastructure, works on it, and pushes a branch.